About 15 seconds of silence on a stream prompts the Claude apps gateway to write an SSE (server-sent events) `ping`, on any upstream other than `provider: anthropic`. Before v2.1.229, a gateway stays silent through quiet periods on those upstreams, and the remedies are upgrading it or raising the timeout. One upstream works another way: the gateway relays the Anthropic API's own pings when it is configured with `provider: anthropic`.